During a code review, Amara sees that a junior colleague's Zoom bot creates an object on the heap, never calls its methods and never deletes it. She asks whether this is a bug.

The Windows Meeting SDK guide in the Zoom plugin (anthropics/knowledge-work-plugins) describes that shape as the intended one. Event listeners in the Zoom Windows Meeting SDK follow the observer pattern: the code registers an object, and the SDK notifies it.

```cpp
// SDK maintains the listener internally
audioCtrl->SetEvent(new AudioEventListener());
```

After this call on `audioCtrl`, the audio controller, the SDK holds the listener and calls its methods when events occur. The developer does not call those methods. On memory, the guide states: "The SDK manages listener lifecycle. Use `new` and let SDK handle cleanup." By that account, both the missing calls and the missing delete match the pattern.